The `1/sqrt(n·R)` approximation estimates the noise floor of a pass-rate eval from its case count n and its reps per case R. The noise floor is the half-width of the paired-difference 95% confidence interval. Two reference points are useful when sizing an eval for a Claude API application. At 25 cases and 2 reps, the floor is near ±14 points. At 100 cases and 2 reps, it falls to about ±7 points.